A veterinary clinic's scheduling agent is already deep in a conversation when the team ships a vaccine-reminder action. They want it available later without disturbing the reasoning Claude has built up, and their plan is to wait until every open chat ends.

Waiting is not required. On the Claude API, replayed `thinking` blocks face the preserved-thinking prefix check, which verifies that the conversation before each block is unchanged. A tool added with `defer_loading: true` does not fail that check as long as nothing has referenced it yet:

```json
{"name": "send_vaccine_reminder", "description": "Schedule a vaccine reminder", "input_schema": {...}, "defer_loading": true}
```

Leave at least one non-deferred tool in `tools` (a tool search tool counts). If every tool is deferred, the request returns a 400 unless it sends the `inline-tools-2026-09-15` beta header and `messages` holds a `tool_addition` block.